`connect_to_server` is the method through which the Python tutorial client for the Model Context Protocol (MCP) reaches a server. It receives a command and that command's arguments, which `main` takes from the command line:

```python
await client.connect_to_server(sys.argv[1:])
```

Any command that starts a stdio server is accepted. The client launches that server as a subprocess, and once the connection is open it lists the tools that the server makes available. The tutorial client is built on Python MCP SDK 2.4.0 or higher.